An access token in Claude Platform OAuth (beta) has billing limits that depend on the connection, or recorded link to your app, that it was returned for. A customer's access token can bill only that customer. The access token of a sign-in connection, which ties a person's Claude account to your app, can't bill anyone at all.